The lead developer at an indie game studio likes short programs but worries that shrinking the team's scheduling bot will change what it says. He wants evidence before he removes the cycle that passes lookups back and forth with Claude.

Anthropic's calendar-agent tutorial builds the same Python agent both ways on `claude-opus-5-6`: once with a hand-written multi-tool loop, and once with the beta tool runner, `client.beta.messages.tool_runner()`. Both get the prompt "Check what I have on Monday, March 30, 2026, then schedule a one-hour planning session that day that avoids any conflicts." The expected output is identical:

```text
I checked your calendar for Monday, March 30 and found an existing meeting from 2pm to 3pm. I've scheduled the planning session for 10am to 11am to avoid the conflict.
```

Only the code differs. The runner version has roughly half the lines, no manual loop, and a schema next to each function's implementation.